**`service_accounts.workspaces` and the Default Workspace exception**

`client.beta.organization.service_accounts.workspaces` has an `add()` method that places a service account in a workspace. Workload identity federation (WIF) depends on it, because token exchange requires the account to belong to the workspace named in the federation rule. In this Python SDK example for the Claude Admin API, `sa` is the service account and the credential is an `org:admin` OAuth token:

```python
client.beta.organization.service_accounts.workspaces.add(
    sa.id, workspace_id="wrkspc_...", workspace_role="workspace_developer"
)
```

Skip the call if the rule points at the Default Workspace, where the service account is a member already.